Each `claude --cloud` command in Claude Code creates its own cloud session that runs independently, so issuing several runs the tasks in parallel:

```bash
claude --cloud "Fix the flaky test in auth.spec.ts"
claude --cloud "Update the API documentation"
claude --cloud "Refactor the logger to use structured output"
```

When a session completes, you can create a PR from claude.ai/code, or teleport the session, which pulls it into your terminal so you can continue working.